**Confirming that a CLI follow-up went through**

After posting a message to a running Claude Code cloud session from the terminal, check the command's output to see whether the send worked. This applies, for example, to a session on a self-hosted environment, in public beta for Team and Enterprise plans.

```bash
claude -p "your message" --cloud <session-id>
```

On success you get the ID of the session and a view link that opens it, together with the confirmation text `Sent to cloud session.`